Claude, acting as a support ticket classifier, can explain briefly why it chose each class. The explanation serves the support team in two ways: it helps people trust the automation, and it helps them adjust the automation when needed. Many traditional machine learning (ML) models, by comparison, reveal little about their decision-making process. A need for explained classification decisions is therefore a key indicator that a large language model such as Claude suits the routing task better than a traditional ML approach.